**Q: Surely the risk ratings from Anthropic's feature-risk-assessment skill come out the same for any company with the same feature?**

They aren't supposed to. Before finalizing, the skill, which is part of the `product-legal` plugin in the claude-for-legal repository, runs a calibration check against the Risk calibration section of this file:

```
~/.claude/plugins/config/claude-for-legal/product-legal/CLAUDE.md
```

The check asks whether the assessment is calibrated to this particular company or is generic. The result should reflect the actual regulatory posture, litigation history and risk appetite captured in that practice profile. The skill's own example is that a risk rated "High" at a company under a consent decree might be "Medium" at one that isn't.